**Q: I ran into Gusto blocker messages I don't understand, including one about hourly employees when I'm only paying salaried staff this time. What do they mean?**

The payroll-prep skill in Anthropic's small-business plugin explains three Gusto payroll blockers, which come back from `list_payroll_blockers`:

- **"check payments unsupported"** means the company pays by paper check. The integration cannot stage that, so the owner runs that part in Gusto directly.
- **"bank account not connected via Plaid"** means the owner needs to connect the bank in Gusto's settings.
- **"hourly employees unsupported"** can block at the account level even when the run is salaried-only, which accounts for your case.

With any of these, the skill still builds and validates the run and delivers a run sheet with the blocker list.